**Q: Experienced counsel here. Am I right that reg-gap-analysis is expected to cite specific provisions and mark whatever is still unsettled?**

You are. The reg-gap-analysis skill, in the ai-governance-legal plugin of anthropics/claude-for-legal, gives Claude three related instructions for its research. It is to cite the regulatory text with pinpoint references, meaning citations to the exact provision. It is to flag provisions that are subject to ongoing interpretation, delegated acts, or pending rulemaking. It is also to "verify currency before advising", that is, to check that the material is up to date. The reason the skill gives for that check is that the AI regulatory landscape changes quickly.